Building on a Model Context Protocol (MCP) extension found at `specification/experimental/<name>`, or in a repository named `experimental-ext-<name>`, comes with no stability guarantee. The design can be altered in any way, with no warning, or vanish altogether, and only an Extension Maintainer (a listed maintainer of the extension's repository) has to approve the change. SEP-3392, created on 2026-09-25, calls this the Experimental stage. That SEP is Final and records the accepted design rather than later protocol changes.